**"Where's my package?" and "can I return this?" are half our traffic. Where would the Claude for commerce shopping agent get those answers, and what must I build?**

The answers come from your own order and policy systems. The shopping agent handles order, delivery, return, and policy questions by consulting them.

What you build is a single backend interface. You implement it over six services: catalog, cart, preferences, order, policy, and fulfillment. That one interface is how the agent reaches your business, for shopping tasks and for after-sale questions alike. It contains no method that places an order or moves money.